How many people must be screened, women and minorities included, for a trial to reach its target enrollment? That anticipated number, along with a target sample size broken down by gender, race and ethnicity, and age, is information a protocol writer is invited to record either in the protocol's recruitment text or in the manual of procedures (MOP). Whatever is entered should agree with Section 9.2, Sample Size Determination. The suggestion appears in Section 5.5, "Strategies for Recruitment and Retention," of the NIH/FDA protocol template in Anthropic's Clinical Trial Protocol skill.